**Q: I assume that when a lockup date is missing, the alts brief just plugs in the typical lockup for that fund type?**

That assumption is mistaken. The `/alts-brief` skill in Anthropic's Claude for Financial Advisors plugin tells Claude never to assume a standard lockup for a structure. Lockup and liquidity terms include the lockup end date, redemption windows or gates, and "committed capital, no redemption" for drawdown funds. The skill notes that these usually live in the fund's own documents rather than in a platform field, so it expects them from the firm's document store, an uploaded statement or the advisor. Missing terms get one of two marks: "not available", with the platform's own words, when a platform read answered without them, and "— pending [source]" when nothing has answered yet or an error blocked the read.